The synthesize-research skill in Anthropic's product-management plugin directs Claude to extract six things from every research source it processes. These are key observations (what users said, did or experienced), verbatim quotes that illustrate important points, behaviors (what users actually did versus what they said they do), pain points (frustrations, workarounds and unmet needs), positive signals (what works well, moments of delight), and context such as user segment, use case and experience level.